**Scopes that let a Claude Enterprise key read the allowlist**

Suppose a Claude Enterprise organization has an organization-level Admin API key carrying the `read:org_audit` scope. That key can already read the organization's IP allowlist through the Claude API, and so can an organization-level Admin API key with `read:ip_allowlist` or with `write:ip_allowlist`. These three scopes are the ones accepted in Claude Enterprise by the Get IP Allowlist endpoint, `GET /v1/organizations/ip_allowlist`. It is in beta, so calls must include `anthropic-beta: admin-ip-allowlist-2026-10-22`.